Uploaded files, execution artifacts and outputs all share one retention rule when Claude processes them in a server-side sandbox: they are kept for as long as 30 days. The rule is not limited to those three examples, since it reaches any data processed within the container environment. These sandbox containers are where Claude runs code on the Claude API, and the feature that uses them is the code execution tool, added to a request under the name `code_execution`.